**Exercise with solution: a `subtract` tool, from definition to result**

*Task.* A Go program uses the Anthropic Go SDK and runs its own tool loop against the Claude Messages API. Fill the four gaps so that it offers a tool that subtracts integer `y` from integer `x` and answers each call.

```go
subTool := anthropic.ToolParam{ /* gap 1 */ }
tools := /* gap 2 */

// after a response whose stop reason is tool_use
toolResults := []anthropic.ContentBlockParamUnion{}
for _, block := range resp.Content {
    /* gap 3: find the call and decode it; gap 4: build its result */
}
```

*Solution.*

```go
subTool := anthropic.ToolParam{
    Name:        "subtract",
    Description: anthropic.String("Subtract y from x"),
    InputSchema: anthropic.ToolInputSchemaParam{
        Properties: map[string]any{
            "x": map[string]any{"type": "integer"},
            "y": map[string]any{"type": "integer"},
        },
    },
}
tools := []anthropic.ToolUnionParam{{OfTool: &subTool}}

toolResults := []anthropic.ContentBlockParamUnion{}
for _, block := range resp.Content {
    switch variant := block.AsAny().(type) {
    case anthropic.ToolUseBlock:
        var in struct {
            X int `json:"x"`
            Y int `json:"y"`
        }
        if err := json.Unmarshal([]byte(variant.JSON.Input.Raw()), &in); err != nil {
            log.Fatal(err)
        }
        result := fmt.Sprintf("%d", in.X-in.Y)
        toolResults = append(toolResults,
            anthropic.NewToolResultBlock(block.ID, result, false))
    }
}
```

*Marking notes.*

- Gap 1 earns credit for a bare string in `Name`, `anthropic.String(...)` in `Description`, and a map of properties. The schema itself uses no struct tags.
- Gap 2 fails with a bare `ToolParam`. The `Tools` field of `anthropic.MessageNewParams` takes `ToolUnionParam` values, and `OfTool` receives a pointer.
- Gap 3 needs the type switch on `block.AsAny()`. The `json` tags belong here, on the struct that receives the decoded arguments.
- Gap 4 passes the tool use ID (`block.ID`), the content as a string, and `false` for `isError` because the call succeeded. The returned value is already a `ContentBlockParamUnion`, so it goes straight into `toolResults`.